**An older tutorial builds messages with keyword arguments. Why doesn't it run?**

Fresh install of the Anthropic Python SDK v2, copying `MessageParam(role="user", content="Hello")`.

**Answer:** That tutorial targets v1, where `anthropic.types.MessageParam` was a single `TypedDict` that you could call. In v2 the name refers to a union of three role types, and calling it raises a `TypeError`. A type checker flags the call as well. Use a dict with an annotation:

```python
message: MessageParam = {"role": "user", "content": "Hello"}
```

`BetaMessageParam` behaves the same way. If the tutorial later subclasses either name, that raises a `TypeError` too. Inherit from the type for one role, such as `UserMessageParam`.